**Thread sessions and channel sessions in Claude Tag**

A session in Claude Tag comes in two kinds. Every thread Claude takes part in runs a thread session of its own, which holds that one conversation. Some channels also have a channel session, which belongs to the channel itself. Claude works from the channel session at the channel's top level, outside any thread. When Claude replies to a top-level message that no one mentioned it in, the channel session is the one replying. Not every channel has a session of its own.